A museum's collections team runs a remote server that exposes its catalog as tools, and a C# developer must tell the visitor-guide agent where to find it. She needs the exact shape of that declaration.

In Claude Managed Agents (beta), the MCP connector takes Model Context Protocol (MCP) servers in an array at agent creation. The array is `mcp_servers`, spelled `McpServers` in C#, `mcpServers` in Java and PHP, and `MCPServers` in Go. Every entry needs three fields:

- `type`, always `"url"`
- `name`, 1–255 characters, unique within the agent
- `url`, the remote endpoint, at most 2,048 characters

```json
{ "type": "url", "name": "catalog", "url": "https://mcp.example.com/catalog" }
```

In C# those fields are `Type`, `Name` and `Url`. No token belongs here, and the server also needs a matching `mcp_toolset` in the tools array. On Amazon Bedrock, AgentCore Gateways replace server URLs.